**Q: My host app passes an environment variable mask to Claude Code through `sandbox.credentials`, and nothing happens. Bug?**

That is intended behavior. When an app passes settings while launching Claude Code (parent settings), Claude Code forwards its `sandbox.credentials` entries only in stripped form. An `envVars` entry with `mode: mask` doesn't get forwarded at all, which leaves `deny` as the sole restriction a parent can express through `envVars` entries. If your app needs to restrict a variable through this channel, it has to use `deny`. Those `deny` entries do go through, but they are trimmed as well: each one keeps just its `path` or `name` and its mode.